Suppose an admin on Claude Platform disables Anthropic Human Review for one workspace through Enterprise Data Controls (in beta on Claude Platform). That change automatically starts a record of Anthropic staff viewing the workspace's data, and there is no way to switch that record off. Turning on Enterprise Frontier Safeguards (EFS) or attaching a customer-managed key has the same per-workspace effect. Claude Models on Google Cloud (Anthropic managed) follows the same rule, although EFS is the only way to disable Anthropic Human Review there. The feature that these changes activate is Access Transparency.